**Beginner question: is the skills API just one flat list of things, or is there more structure I should know about?**

There are two levels in the Claude Skills API. Skills sit at `/v1/skills`, and each skill has its own versions nested at `/v1/skills/{skill_id}/versions`. The same four actions exist at both levels:

| Action | Skill | Version |
| --- | --- | --- |
| Create | CreateSkill | CreateVersion |
| List | ListSkills | ListVersions |
| Get | GetSkill | GetVersion |
| Delete | DeleteSkill | DeleteVersion |

Create uses `POST` and list uses `GET` on the collection path. Get and delete add an identifier: `{skill_id}` for a skill, and `{version}` for one of its versions. The Skills API is out of beta and needs no beta header.